A special education co-teacher in a middle school science class has seen struggling students lean on hints so heavily that they never finish a task alone. He asks how much printed help a worksheet for them should carry, and where it should stop.

The science reference of the `k12-lesson-differentiation` skill, in Anthropic's anthropics/k12-teacher-skills repository, gives a below-level fade pattern for embedded scaffolds, meaning supports printed on the task itself such as organizers, sentence supports or hint text:

| Task | Embedded scaffolds | Pattern |
|---|:-:|---|
| Observation task | Up to 2 | Structured |
| Representation task | Up to 1 | Guided |
| CER task | 0–1 embedded (frame at header level OK) | Productive struggle |
| Reflection prompt | 0 | Independent |

The CER task asks for a claim, evidence and reasoning. A CER frame at the top of the worksheet is allowed there. By the reflection prompt, the student works with no embedded support.